`refused_guest` appears as the `edr_outcome_kind` of Claude Desktop's `lam_vm_edr_extension_install_failed` event when Claude's virtual machine declined to install the EDR (endpoint detection and response) package and the script didn't run. The next step is to check the package and its signature with the vendor. Common reasons under this kind are `signature_file_missing`, `signature_invalid`, `signature_expired`, `vendor_unknown` and `script_missing`.